A developer building a property-management assistant writes a setup script that registers an address for Anthropic's alerts, planning to choose the alert types later. The request comes back with a `400`.

The script uses organization webhooks, a Claude API beta managed through the Admin API. A create request that lists no event types returns `400`. So does a `url` that doesn't meet the endpoint field rules, and so does any request from an organization with no default workspace. For the `url` and missing event type cases, the error message says what's wrong, so the script should print it.

Here the fix is to fill in `enabled_events` at creation. The Python SDK sends the `webhooks-2026-10-07` beta header itself:

```python
client = anthropic.Anthropic()

endpoint = client.beta.organization.webhooks.create(
    url="https://example.com/anthropic-webhooks",
    name="Key alerts",
    enabled_events=[
        "external_key.failed",
        "external_key.recovered",
    ],
)
```